API spend enters a latency investigation at only one of the three evidence-gathering steps. Reading the timing logs that a Claude API application already keeps produces no charge, and neither does reading its code. Running the current setup and timing it does produce a charge. That run is called a timed baseline run, it is the costliest of the three methods, and its expected cost should be stated and agreed to before it starts.